# Questions and answers: predicting JSON shape from Java classes in Claude structured outputs

These answers cover schemas that the Claude Java SDK derives from classes for structured outputs, the feature that holds Claude's reply to a JSON schema.

**Where do inherited fields appear?**
At the same level as the subclass's own fields. If `Base` declares `public String a` and `Derived extends Base` adds `public String b`, the output for `Derived` looks like `{"a": "hello", "b": "world"}`.

**How do I get sub-objects instead?**
Hold the other classes as fields. Suppose `A` has `public String a` and `B` has `public String b`. A class `Composed` declaring `public A composedA;` and `public B composedB;` gives nested output such as `{"composedA": {"a": "hello"}, "composedB": {"b": "world"}}`.

**What key does an encapsulated field get?**
The getter supplies it. In this class the JSON key is `"myValue"`:

```java
static class Holder {
    private String myValue;
    public String getMyValue() { return myValue; }
}
```

**My accessor isn't named like a conventional getter. Can it still be used?**
Yes. Put Jackson's `@JsonProperty` annotation on the method.

**Can a `Map` field stand in for a nested object?**
A field typed as `Map` gives the SDK no named members to list, so the derived `"properties"` field is empty and validation fails. When the keys are known in advance, declare them as `public` fields on a small class and compose that class into the parent, as `Composed` does with `A` and `B`.